To estimate cost per request, the owner of a chess-coaching site measures the length of the reasoning text Claude returns and adds it to the answer's length. The API's reported output tokens come in far above that figure.

The site has thinking `display` set to `"summarized"`. In that mode the `thinking` field of each thinking block holds a summary that keeps the key ideas, not the raw thinking. A different model writes that summary, and the model that did the thinking never receives it. Output tokens on the Claude API count the full thinking, so measuring the summary doesn't give the token count.

For cost tracking, the site should read billed tokens from the response's `usage` and drop the length-based estimate. The interface should also label the panel as a summary, since players aren't seeing Claude's raw reasoning about the position.